**Q: Tests cover correctness in my Claude API coding eval, but "is the diff minimal?" is scored by a model. Why should anyone believe a subjective number like that?**

The case for it rests on one figure: how often the LLM judge (the model doing the scoring) agrees with labels that a human assigned independently. Diff minimality is a taste metric, a quality that a programmatic check can't see, so agreement with people is the evidence that lets a cautious eval owner trust it at all.

Get a few dozen cases labelled by a human working independently of the judge, compare the verdicts, and report the agreement. A result well below ~90% on clear-cut cases means the judge prompt needs more work before the metric steers anything.